The `telemetry.log` and `telemetry.mark` hooks of Claude Code's built-in `telemetry` mod run beneath the mod's gate, which has already decided that the caller is allowed. Each hook checks the entry and queues its analytics row, then answers:

```js
{ value }
```

When the entry breaks one of the mod's rules, the hook answers with the reason instead:

```js
{ deny }
```

As a result, the promise held by the calling plugin rejects, and the rejection names that reason.